A hospital operations VP receives feature documents from several teams and has a few minutes for each before meetings. Her product manager wants drafts she can actually absorb. When the manager runs the write-spec skill from Anthropic's product-management plugin, which is designed primarily for Cowork and also works in Claude Code, the skill tells Claude how to format the result:

```
/write-spec $ARGUMENTS
```

Here `$ARGUMENTS` is the feature or problem statement. The spec or product requirements document (PRD) is to be written in markdown with clear headers and kept scannable. The test the skill sets is that "busy stakeholders should be able to read just the headers and bold text to get the gist." A reader in the VP's position should therefore be able to skim headings such as Problem Statement, Goals and Non-Goals, plus the bolded phrases, and understand the proposal.